Eight groups organize a product counsel profile when a user of Anthropic's Product Counsel plugin sets out to edit it. They begin with Company / who you are, move through Launch review process, Review framework, Risk calibration and Marketing claims, and finish with People, Workflow and Integrations. Together they form the customizable map, the overview that the `/product-legal:customize` skill in the anthropics/claude-for-legal GitHub repository tells Claude to display.